OAuth is the authentication method, and a hosted MCP server is the endpoint, for one Claude Code plugin that brings in meeting notes, transcripts, emails and calendar events. The marketplace listing calls this "secure OAuth authentication," a description that is the listing's own. The plugin is Circleback, and the hosted server it connects to is Circleback's.